**I added hooks to our Enterprise Admin Console JSON, and the next morning Claude Code wouldn't even launch for one developer. I expected the hooks to be skipped at worst. What happened?**

A likely cause is that this developer's computer doesn't accept your organization's commands. On such a computer, `hooks` in your JSON has a larger effect than being skipped: at the next start, Claude Code in the terminal doesn't use your organization's connection. It then starts only if the developer or the computer sets a provider. With no provider set, it doesn't start.

Read the message it prints. It gives the same cause that `/status` shows, that Claude Code `runs commands only from the organization whose commands ran here first`. A computer whose managed settings name your organization in `forceLoginOrgUUID` accepts your commands.